Old 401(k)s, outside brokerage accounts, inheritances, proceeds from a business sale, real estate and a spouse's assets can all be held-away asset opportunities for a financial advisor. A ranked pipeline of these opportunities, drawn from the advisor's own recent meetings, is the output of one skill in the Zocks Advisor Intelligence plugin for Claude. That skill is held-away-radar, and it works only through the Zocks MCP connection.